A shared config file for a stargazing-session planner holds this value, picked after careful testing last year:

```json
{"output_config": {"effort": "low"}}
```

The team is now migrating to another Claude model, and the developer assumes the line can stay because the word means the same thing everywhere.

That assumption is unsafe. On the Claude API, `output_config.effort` sets thinking and tool-call depth, but default effort differs from model to model, and the token allocation behind a given level can change between models. A level validated on the old model is unvalidated on the new one. She should confirm that the new model exposes effort, look up its own default, and start a fresh sweep from there using her saved sample requests and outcome check. The sweep covers only levels the new model accepts with the `thinking` setting her code sends.